The `//iam.googleapis.com/` prefix must be left off when storing a Workload Identity provider's resource name for a GitLab job that runs Claude Code on Google Cloud's Agent Platform. A correct value looks like `projects/123456789/locations/global/workloadIdentityPools/my-pool/providers/my-provider`, and it belongs in the CI/CD variable `GCP_WORKLOAD_IDENTITY_PROVIDER`. The service account's email goes in `GCP_SERVICE_ACCOUNT`, and the Google Cloud project ID goes in `GCP_PROJECT_ID`. All three are among the variables that Claude Code GitLab CI/CD, currently in beta, uses on this provider.